No software needs to be installed on anyone's device for a Claude Enterprise organization to have prompts checked across supported Claude products. The reason, according to Anthropic, is where the check is triggered: the hook executes on Anthropic's own servers. This feature, named inference hooks, forwards each governed prompt to an AI security server run by the organization or its security vendor.